A CI maintainer runs dozens of short `claude -p` jobs, each loading several MCP servers through `--mcp-config`. One server is slow to come up, and every job used to sit idle until that straggler had connected.

Claude Code 2.1.89, dated April 1, 2026, changed this in two ways. Connections to `--mcp-config` servers were bounded at 5 seconds instead of blocking on the slowest server. For jobs where even that delay is unwanted, the release added an environment variable that skips the MCP connection wait entirely:

```
MCP_CONNECTION_NONBLOCKING=true claude -p "summarize the build log"
```

The variable was added for `-p` mode. He can leave it unset for jobs where a wait of up to 5 seconds is acceptable, and set it for those that should start immediately.